An authorizing official reviewing a new AI desktop client asks his staff for two things: a formal account of what changed, and the results of security testing on the client. His staff need to know where to get them and on what terms.

For the Claude for Government desktop client, Anthropic provides both. The first is the formal change notification, which FedRAMP requires Anthropic to provide and which contains details associated with the change. The second is a penetration-test summary for the new desktop client. Both are available under NDA (nondisclosure agreement) through Anthropic's trust center, so his staff should go there and expect that condition. In its July 7, 2026 announcement, Anthropic also said that follow-up penetration-test summaries would be provided once available.